**Full model API traffic** is a **Content capture** checkbox in Cowork monitoring (OpenTelemetry export, Team and Enterprise plans), matching the `rawApiBodies` category of the `otlpContentCapture` device key. It adds the request and response bodies of calls to the model. Those bodies include prompts, responses, tool inputs, and tool results, whichever other checkboxes are selected. Cowork sessions on the user's computer carry this content, and some cloud sessions do too, so its presence or absence in the cloud can't be counted on. Chats don't carry it.